**Shutting down a Linked billing app from the Claude Console**

To shut a Linked billing app down permanently, accepting that all customers will be unlinked and that nothing can reverse it, open the app in the Claude Console and go to **Settings**. Pending edits there must be saved or discarded. The button sits under **Danger zone** and is labeled **Delete app**, as is the confirmation that follows. On the OAuth apps page, the row menu for the app offers **Delete** too. This applies to the Claude Platform OAuth beta.